**Q: Our team lives in Capital IQ, and I read a lot of earnings call transcripts. Can Claude work with that material directly, or will I be pasting it in?**

Claude can reach it directly through the S&P Global connector in Claude for Financial Services. That connector gives access to Capital IQ Financials, earnings call transcripts and more. It is a Model Context Protocol (MCP) connector, a direct link between Claude and the data provider, which lets you query the data in natural language and receive responses with source citations. Before you can use it, your organization needs Claude for Financial Services and a valid license to connect to S&P Global as a data provider.